A thousand Claude API requests that each carry the file editing tool add 974,000 input tokens on Claude Opus 4.7 and 745,000 on Claude Opus 4.6, over and above the base tokens of those requests. The totals come from a per-request addition that has two values: 974 tokens for Claude Mythos Preview and for Claude 4.7 and later models, and 745 tokens for Claude 4.6 and earlier models. The tool responsible in both cases is the text editor tool, `text_editor_20250728`.